**Sorting out which security check does what**

Priya, an engineering manager at a logistics startup, has a whiteboard listing five security tools and can't tell whether they overlap. Her team already runs a linter and a dependency checker, and now several Claude tools have been proposed.

These tools are designed as a defense-in-depth stack, meaning several layers that each catch problems at a different stage. The Claude Security plugin for Claude Code is the deep-scan layer in that stack. Beside it sit four others: the security guidance plugin, which reviews code as Claude writes it; Code Review (Team and Enterprise plans), which reviews pull requests; the managed Claude Security product (Enterprise plan), which monitors connected repositories; and the team's existing static analysis and dependency scanners. Priya can keep her current scanners and add the Claude Security plugin for deep, multi-agent vulnerability scans.